**To delete a Jira version I just send DELETE to `/rest/api/3/version/{id}`, same as I do for components, yes?**

Not for versions. In the Jira Cloud REST API, `DELETE` on `/rest/api/3/version/{id}` is deprecated, and that path is listed for `GET` and `PUT`. The jira-api skill in Anthropic's claude-tag-plugins repository gives the replacement as a `POST`:

```
POST /rest/api/3/version/{id}/removeAndSwap
```

Components are different, since `/rest/api/3/component/{id}` does accept `GET`, `PUT` and `DELETE`. If you want to know how many issues refer to a version, call `GET /rest/api/3/version/{id}/relatedIssueCounts`. It returns issue counts by `fixVersion` and by `affectedVersion`.